**Q: Our security team hands out AWS credentials through a script, and nothing gets written to `~/.aws`. Can Claude Code still use Amazon Bedrock?**

Yes. Set `awsCredentialExport` in your Claude Code settings to a shell command that prints AWS credentials as JSON. Claude Code runs the command and calls Amazon Bedrock with what it prints, so the credentials don't have to live in your `.aws` directory.

```json
{
  "awsCredentialExport": "/bin/generate_aws_grant.sh"
}
```

The value is a string containing a shell command line. It can go in any settings file: user (`~/.claude/settings.json`), project (`.claude/settings.json`), local (`.claude/settings.local.json`), or the managed settings your organization deploys. The key is unset by default, and in that state Claude Code uses the ambient AWS credential chain.